The `stream` option should be off in a prompt cache keep-alive, the `max_tokens: 0` request used on Claude Fable 5.2, Claude Fable 5.1 and their Mythos counterparts to refresh an entry while idle. Combining `stream: true` with `max_tokens: 0` is rejected by the Claude API. Streaming is a transport option rather than part of the cached prefix, so turning it off for that single call costs nothing.